**Claude in Chrome tools provided by a host app**

Claude in Chrome tools can be provided by an app that runs Claude Code, and the Claude desktop app's Code tab is one example. Version 2.1.321 of Claude Code changed tools supplied in this way so that they follow the Claude in Chrome policy set by the user's organization.